Three days after saying "pause" partway through setting up her contract assistant, a procurement manager wants to finish, and she hopes she won't have to answer the same questions twice. She runs `/commercial-legal:cold-start-interview` again. That command belongs to the commercial-legal plugin in the GitHub repository anthropics/claude-for-legal, and when she paused, it saved a partial configuration of her answers. When the cold-start-interview skill finds such a paused configuration, it tells Claude to greet her this way: "Welcome back. You paused at [section]. Your earlier answers are saved. Pick up where we left off, or start over?" She learns where she stopped, hears that her answers were kept, and chooses between resuming and starting fresh. The skill instructs Claude not to re-ask questions she has already answered.